**How to use a secret reference in a Claude Tag credential**

A secret reference lets a Claude Tag credential point at a secret that your self-hosted Agent Proxy reads for itself. The proxy is the component through which sessions in a self-hosted environment use connectors.

**Before you start**

- One of your organization's self-hosted environments must have an Agent Proxy key that isn't revoked or expired.
- You need permission to manage your whole organization. If you lack it, ask someone who has it to save the credential.

**Steps**

1. Have an entry in the proxy's secrets file. It says where the secret lives (for example a file, an environment variable, AWS Secrets Manager or Google Cloud Secret Manager) and which hosts may receive it. Note the entry's id, because the credential refers to the entry by that id.
2. Open the custom connector form and either add a credential to a bundle or replace the secret of an existing bundle credential. These are the two moments when the form offers references.
3. Find the **Use secret references from your self-hosted agent proxy** checkbox and confirm that it is selected.
4. Type the entry's id where the secret's value would go. For a header value, that is the **Secret reference** column.
5. Save the credential. Anthropic stores the reference in place of the value.

**If the checkbox isn't there**

Stop before typing anything. An id entered in the ordinary value field is saved as the secret itself, not as a pointer to your secrets file. Check the two conditions above, the valid Agent Proxy key and your permission level, and confirm that you are adding or replacing a bundle credential.